**Continuing an older conversation on Claude Fable 5.2**

Moving a Claude Opus 5.5 or Claude Fable 5.1 conversation onto `claude-fable-5-2` is allowed. The risk lies in earlier edits: if the system prompt, the tool definitions or past messages were changed along the way, a request can fail with a 400 error. Developers who assemble `messages` in their own code should review what that code alters between requests. Those whose history is handled by the Claude Agent SDK, Claude Managed Agents, claude.ai or Claude Code see no difference. The test behind the error is the Claude Fable 5.2 prefix check.